**How long does the federation token from MCP tunnel setup stay valid? I can't find a button to kill it.**

It lasts 1 hour by default, and you don't need to kill it. When you install MCP tunnels on Claude Platform (research preview) with programmatic access, the setup component uses Workload Identity Federation to fetch the tunnel token, generate a CA and server certificate, and register the CA with Anthropic. Workload Identity Federation tokens are short-lived and expire automatically, so nothing is left to revoke after setup completes.

Don't confuse them with the tunnel token in `data/tunnel-token`. That is a separate credential, exported as `TUNNEL_TOKEN` and passed to the `cloudflared` container when you start the Docker Compose deployment.